After each edit to the listing-description instructions at a used-camera marketplace, the developer tries one request, likes the look of the answer and ships. Lately she suspects that some edits made things worse.

Her instructions are an Agent Skill on Claude Platform, and the source of truth for measuring a Skill's effectiveness is its evaluations. An evaluation pairs a request, along with any input files, with a simple rubric of expected behavior, such as a statement that the description mentions the lens condition. Running those evaluations after a change and comparing the outcome against Claude's baseline performance without the Skill tells her whether the Skill is doing its job. One limit applies: there is currently no built-in way to run Skill evaluations. She can create her own evaluation system to run them.